Progress tracking in Claude Code Action, enabled with `track_progress: true`, has four benefits according to the solutions guide. It shows an "In progress" status with checkboxes. It preserves full context by automatically including all PR details, comments and attachments. It suits teams moving from v0.x who miss tracking comments. It also works with custom prompts: the prompt becomes custom instructions while the GitHub context is maintained.

```yaml
track_progress: true
```